Whether effort can change mid-conversation without a prompt cache miss depends on the Claude model. Claude Opus 5, 5.5 and 5.6 allow it, as do Sonnet 5.5 and 5.6, versions 5.1 and 5.2 of Fable and Mythos, and Haiku 5.5 (thinking on only). Claude Opus 4.8, Fable 5 and Mythos 5 accept ordinary mid-conversation system messages but are absent from this list. The Claude API feature in question is the system message with `output_config.effort`, gated by the beta header `mid-conversation-output-config-2026-07-01`.